Dmitri copied working code from his team's Zoom meeting recorder into a new app built on Zoom's Video SDK. The meeting version connects fine, but the new one fails while setting up the connection, even though he changed almost nothing.

The likely culprit is an identifier. The RTMS 5-Minute Preflight Runbook, part of the partner-built Zoom plugin in anthropics/knowledge-work-plugins, explains that Zoom RTMS (backend-first media ingestion) uses different ID fields per product. Meetings and Webinars use `meeting_uuid`. The Video SDK uses `session_id`. For stream context, the integration takes `rtms_stream_id` from the payload. The runbook warns that using the wrong ID field commonly breaks the handshake or signature.

Dmitri should check whether his copied code still reads `meeting_uuid` and switch it to `session_id` for the Video SDK app, while continuing to take `rtms_stream_id` from the payload.